Some users of a 3D-printing desktop app can't finish logging in with their Claude accounts, because another program on their machine already holds the one port that the app always listens on.

Signing in with Claude (beta) lets a desktop or CLI app avoid a fixed port. Such an app, whichever client type it is, can receive the callback on `localhost`, `127.0.0.1`, or `[::1]`. To accept any port, the developer registers the redirect URI with an asterisk in the port position. At login time, the app picks a free port and sends that real number in `redirect_uri`:

```
Registered:    http://localhost:*/callback
redirect_uri:  http://localhost:53127/callback
```

The asterisk belongs in the registration, and the request itself carries the actual port. The general redirect URI rules, shared with Linked billing, are in the OAuth endpoints and parameters reference.